**Sorting exercise: four ways one company uses Claude, and which of them have ZDR**

A company has one account with two organizations. Organization A is a Commercial organization with a legacy zero data retention (Legacy ZDR) arrangement for the Claude API. Organization B was created later under the same account, and nobody has spoken to Anthropic about it. The company also has a Claude Enterprise organization. Decide for each use whether zero data retention (ZDR) covers it.

1. A backend team runs Claude Code with pay-as-you-go API keys from Organization A.
2. A prototype team runs Claude Code with pay-as-you-go API keys from Organization B.
3. A platform team uses Claude Code through Claude Enterprise.
4. Analysts build spreadsheets with Claude for Excel.

**Answers**

1. Covered. Claude Code used with pay-as-you-go keys from a Commercial organization comes under that organization's Legacy ZDR arrangement, and Organization A has one. If metrics logging is enabled, productivity data such as usage statistics is still exempt.
2. Not covered. Sharing an account with Organization A gives Organization B nothing, because ZDR is enabled one organization at a time and doesn't carry over to new ones. The Anthropic account team has to enable it for B separately.
3. Undetermined from the facts given. Access through Claude Enterprise belongs to a different offering, ZDR for Claude Code on Claude Enterprise, so Organization A's arrangement does not settle the matter. The team is covered if Anthropic has enabled that offering for the Claude Enterprise organization, and isn't covered by it otherwise.
4. Not covered. Claude for Excel does not currently support ZDR, whereas Claude Code has the two routes seen in cases 1 and 3.